Three slope measures describe the government yield curve on the LSEG Financial Analytics Plugin's macro and rates dashboard: 2s10s, 3M-10Y and 5s30s, each being the gap in yield between two maturities. They are computed from yields extracted at standard tenors, and the curve's shape is classified as well. The `/macro-rates` command tells Claude to obtain the country's curve for this purpose with a list call followed by a calculate call to `interest_rate_curve`.